**Q: My Claude API agent worked fine in testing, but on long tasks it runs out of room before finishing. My prompts are short. What is filling it up?**

Look at your tools. On Claude Platform, two tool-related things take up the context window: the tool definitions you send, and the `tool_result` blocks (the outputs returned to Claude after tool calls) that pile up in the conversation.

An agent can run into the limit in two ways. If it has many tools, the definitions claim space from the start. If it runs for many turns, the results keep accumulating. Either one can use up the available context while the task is still unfinished, which explains why a brief test passes and a long-running job fails.